**Handling a `max_tokens` cutoff with the advisor tool**

A `max_tokens` cutoff leaves an incomplete assistant turn in an agent loop that uses Claude's beta advisor tool, where an executor model consults an advisor model. There are two recoveries:

- Remove the truncated turn from `messages` and retry with a larger `max_tokens`.
- Only when the turn holds no `tool_use` block, keep it and add a new user message to continue the response.

Sending the request again with the truncated turn as the final message is not a recovery. That counts as a prefill, and Claude 4.6 and later models reject it.